# Code Review: A Cleanup Routine Using the Anthropic Go SDK

This change, written against `anthropic-sdk-go`, assumes that every resource is removed with the same kind of `Delete` call.

```go
_, err = client.Skills.Versions.Delete(ctx, skillID, versionParams)       // 1
_, err = client.UserProfiles.Delete(ctx, userProfileID)                   // 2
_, err = client.Organization.ExternalKeys.Delete(ctx, externalKeyID)      // 3
_, err = client.Organization.APIKeys.Delete(ctx, apiKeyID)                // 4
_, err = client.Organization.Federation.Issuers.Delete(ctx, issuerID)     // 5
```

**Line 1 passes the wrong string.** `Skills.Versions.Delete`, like `Skills.Versions.Get`, expects the version in that position and not the skill ID. Write `Delete(ctx, version, versionParams)` with an `anthropic.SkillVersionDeleteParams`. It sends DELETE /v1/skills/{skill_id}/versions/{version} and returns `*anthropic.DeletedSkillVersion`.

**Line 2 is missing an argument.** All three single-profile methods take a params value after the ID: `anthropic.UserProfileGetParams` for `Get` (GET), `anthropic.UserProfileUpdateParams` for `Update` (POST) and `anthropic.UserProfileDeleteParams` for `Delete` (DELETE). The path is /v1/user_profiles/{user_profile_id}, and a deletion returns `*anthropic.DeletedUserProfile`.

**Line 3 is correct.** Deleting an external key needs just the context and the ID. The request is DELETE /v1/organizations/external_keys/{external_key_id}, and the result is `*anthropic.OrganizationExternalKeyDeleteResponse`.

**Line 4 will not compile.** `client.Organization.APIKeys` offers `Get`, `Update` and `List` only. The method that changes a key is `Update(ctx, apiKeyID, body)`, which takes an `anthropic.OrganizationAPIKeyUpdateParams`, posts to /v1/organizations/api_keys/{api_key_id} and returns `*anthropic.APIKey`.

**Line 5 names a method that is absent too.** Federation issuers have `Archive` where other services have `Delete`:

```go
issuer, err := client.Organization.Federation.Issuers.Archive(ctx, issuerID)
```

That call is POST /v1/organizations/federation_issuers/{federation_issuer_id}/archive, and it returns `*anthropic.FederationIssuer`.